Some Bundles must be edited in claude.ai because of what they are attached to. Examples include an Enterprise Grid as a whole, a project, an environment, the organization, a member's account, and a member's one-to-one chat with Claude. For these Bundles the Claude Tag API, a beta for Claude Enterprise organizations, still lets you delete credentials. It rejects other change requests, even ones with no effect, with status `400` and the code `bundle_attachment_not_supported`.